Choosing how many tokens an agent may aim to spend on reasoning is not possible in Managed Agents on Claude Platform. An agent built on a Claude 4.5 model still thinks against a budget, but Managed Agents turns that manual thinking on itself and the number cannot be altered. Agents on later models get adaptive thinking. The missing option is extended thinking, the deprecated `thinking.type: "enabled"` setting with `budget_tokens`, which only the Messages API accepts. Developers are directed to effort in its place.